**Q: Max plan, Windows PC. What do I need to let a Claude Code cloud session use my computer?**

On Pro, Max, and Ultra plans, an x64 Windows computer needs Claude Desktop v19.28495.0 or later. Connecting a Windows computer is rolling out gradually, so it may not have reached you yet. On those same three plans, macOS and Linux need Claude Desktop v5.11492.5 or later.

The session matters as well as the app version. You can connect a computer only in cloud sessions that you start yourself outside a project. Team is the fourth plan where connecting a computer is available, and it has its own version and admin requirements.